**The EU Cyber Resilience Act (CRA) escalation rule in MCP**

The EU Cyber Resilience Act (CRA) escalation rule binds Maintainers of the Model Context Protocol (MCP) project who learn of an actively exploited vulnerability or a severe incident. They must notify a Core Maintainer or Lead Maintainer immediately in `#security-disclosures` on Discord while they fix the problem. The Core Maintainer or Lead Maintainer who was notified then works with the Linux Foundation CRA steward.